CMEK (customer-managed encryption keys) lets Claude Platform and Claude Enterprise use a key that you manage, for example in Google Cloud KMS, and the choice of key is final. On Claude Platform the commitment comes when you attach the key to a workspace. On Claude Enterprise it comes when you add the key to the organization. From that moment the key can't be taken off or exchanged for a different one. Should the key be deleted, Anthropic can't recover the data that it protects.